**HTTP POST in MCP Streamable HTTP**

HTTP POST is how a client delivers messages on the Streamable HTTP transport of the Model Context Protocol (MCP), revision 2026-07-28. Every JSON-RPC message from the client MUST be a new POST request to the MCP endpoint, the server's single HTTP path. The body MUST hold one JSON-RPC request or one JSON-RPC notification. JSON-RPC responses are excluded: the client MUST NOT send them.